# Reading Zoom Granular OAuth Scopes in the Zoom Plugin

The Zoom plugin is a Claude plugin for planning, building and debugging Zoom integrations. It lives at `partner-built/zoom-plugin` in Anthropic's knowledge-work-plugins GitHub repository. Its OAuth skill carries a reference file, `skills/oauth/references/granular-scopes.md`, which pairs Zoom API endpoints with the granular OAuth scopes they need. The file credits Zoom's own page, https://developers.zoom.us/docs/integrations/oauth-scopes-granular/, for its content.

## The four parts of a scope

In the tables for Conference Room Connector (CRC) and for Contact Center address books, a scope is a string of four parts joined by colons: a product prefix, an action, a resource and a level. Two examples show the pattern:

```
crc:read:room:admin
contact_center:write:address_book:admin
```

The first has the prefix `crc`, the action `read`, the resource `room` and the level `admin`. The second has the prefix `contact_center`, the action `write`, the resource `address_book` and again the level `admin`.

## How actions follow endpoints

Within those same tables, the action tracks the verb in the endpoint's name. Endpoints named Get or List take `read`. Create endpoints take `write`, Update endpoints take `update`, and Delete endpoints take `delete`. Creating and updating therefore call for different scopes, even on the same resource.

## How the CRC tables are organized

All CRC scopes begin with `crc`. The endpoints fall into five groups: Account, API Connector, Cisco/Polycom Rooms, Participant and Room Template. Each CRC endpoint appears with two scopes that differ only in the last part, one ending in `:admin` and one ending in `:master`.